**What the retrieve local session endpoint returns**

`GET /v1/compliance/apps/sessions/local/{local_session_id}` in the Claude Compliance API responds with the same session object that the API's list endpoint for local sessions returns. A local session is a session that ran in a product such as Cowork or Claude Code. The sameness extends to `user.email_address`, the email address of the session's authenticated user, which the retrieve endpoint resolves the same way the list endpoint does.